**What would a rule look like that blocks the Claude for Office add-in on files carrying a particular label?**

The claude-for-msft-365-install plugin's bootstrap command gives this example for the bootstrap response, the per-user JSON your endpoint returns to the add-in:

```json
"access_policies": [
  { "effect": "deny", "action": "addin.access",
    "resource": { "type": "open_file",
      "identifiers": [{ "type": "mip_label_guid", "equals": "<guid>" }] } }
]
```

The statement's effect is `deny` and its action is `addin.access`. Its resource is of type `open_file`, matched by an identifier of type `mip_label_guid`, the GUID of an MIP label. `<guid>` is a placeholder, so put your label's actual GUID there. Send `access_policies` as a real array, and repeat any org-wide statements, because it replaces the manifest's array for that user.